`user.custom_tool_result` is the event through which a developer's application returns the outcome of a custom tool in Claude Managed Agents. It answers an `agent.custom_tool_use` event, which the agent emits to signal the call. Between the two events, the application runs the tool, provided the call is allowed. Custom tools are the type that the developer executes rather than Anthropic, so handling the call and sending the result both fall to the application.